**My understanding is that `'allow'` means "go ahead and run it, server." Is that also true for custom tools in Claude Managed Agents?**

No. For a custom tool, `result: 'allow'` in a `user.tool_confirmation` event grants permission and does nothing more. The call described by the `agent.custom_tool_use` event is still yours to run in your client code. When such an event arrives with `evaluated_permission === 'ask'`, treat approval and execution as two separate jobs. First send the confirmation, with `tool_use_id` set to `event.id`. Then, having allowed the call, execute the tool yourself and return its outcome as a `user.custom_tool_result` event. A handler that stops after the confirmation leaves the allowed call unexecuted.